**Who secures the place where tools execute?**

The answer depends on the first decision in a secure Claude Managed Agents (beta) deployment, which is where the agent runs. Anthropic secures the sandbox if you use a cloud environment, and you secure it if you host it yourself. Ask whether the tools are required to run on infrastructure under your control. A yes points to a self-hosted sandbox. A no points to the recommended option, the cloud sandbox.